A ferry operator's timetable assistant needs to call a ticketing service from shell commands. Its developer tries to register the service's key as an environment variable credential on the company's own agent server, and the server won't take it. Nothing is broken: one component hasn't been switched on.

Self-hosted Claude Managed Agents includes an egress gateway named `cma-egress`. It comes in the release archive and works as a proxy between your sandboxes, where agents run commands, and the internet. An environment variable credential leaves only a placeholder in the sandbox and relies on the gateway to supply the real secret. The gateway starts out off, and the server accepts these credentials only once it is on.

Turn it on through `.env` on Docker Compose or the Helm values files on Kubernetes. Afterward, sandboxes reach the internet only through the gateway.